Ingrid runs IT for a mid-sized architecture firm, and every quarter she emails staff asking them to clear out their old Claude conversations. Few people do it, and she wants the cleanup to happen without reminders.

Her firm is on a Claude Enterprise plan, so custom data retention controls fit the job. The feature lets an organization decide how long Claude stores conversation data and project data, and it is available to Enterprise plan customers. An Owner or Primary Owner sets a retention period of at least 30 days and saves it. From then on, chats and projects that pass the period are deleted. Ingrid should check the number first, because saving immediately and permanently deletes anything already outside the new period.